Custom skills uploaded to a workspace and skills discovered in a mounted GitHub repository are written in one and the same `SKILL.md` format in Claude Managed Agents (beta). A repository isn't limited to one skill, and a skill directory can hold supporting files next to its `SKILL.md`. This example has two skills, the second shipping a script:

```text
.claude/skills/code-review/SKILL.md
.claude/skills/release-process/SKILL.md
.claude/skills/release-process/scripts/run_checks.sh
```